General access, found in a Claude project's "Share" menu, controls whether a classic project you created is public or private, and you can change it at any time on Team and Enterprise plans. Open the project and click "Share" to the right of the project name. Selecting "Everyone at [your organization]" makes the project public, and selecting "Only people invited" makes it private. This assumes admins have left public projects and project sharing enabled for your organization.